**Is there a list of tools Claude can connect to?**

*Before I start setting things up, I'd like to see what's available. Does a catalog exist somewhere?*

It does. Anthropic maintains a connectors directory, a catalog of the connectors that link Claude to other tools. You can search it, and you can filter it by category or by type.

Both types of connector appear there. Web connectors cover cloud services and applications such as Gmail, Notion, Slack, Asana, Linear and Stripe. Desktop extensions are local tools that run on your computer through the Claude Desktop app. Keep in mind while searching that entries are connectors rather than individual applications, so a single entry may cover several related tools.